**Reading the user's selected text from a mod**

A Claude Code mod, which is a plugin that modifies deeper behavior, may need whatever the user most recently highlighted in fullscreen mode. On October 2, 2026, version 2.1.288 of Claude Code introduced a call that hands back that text, plus the transcript row if the selection sits inside a single row. The call is `$.ui.selection()`.